A Claude API response can end before the work is done: it may hit `max_tokens`, reach the server timeout, or stop with `pause_turn`. In those three cases the response can include a resumption token. Returning the token along with the complete blocks has Claude continue from its stopping place. The feature behind this is Resumable Messages, in beta since December 22, 2026 under the beta header `resumption-2026-10-08`.